**Tracking down a cache miss when bash is in the request**

An unexpected prompt cache miss in a Claude API coding agent sends a developer looking for a cause. The general triggers are the place to look: modified tool definitions, a toggled web search or citations setting, a different `tool_choice`, images switching between present and absent, or changed thinking parameters. No extra tool-specific rule needs checking for bash, which is a standard client tool without any special caching interaction. That sets it apart from web fetch, whose enabling or disabling invalidates the system and messages caches.